An auditor reviewing a client's crypto books opens one large disposal and finds that the older purchase lots behind it are not all shown. He needs the whole queue of lots visible for that transaction.

The tres-cost-basis skill in the TRES Finance plugin for Claude Code explains the gap: by default, TRES Finance trims old inventory lots to reduce storage. For a specific transaction where the complete inventory queue is needed, full inventory saving can be toggled with this mutation:

```graphql
mutation SetFullCostBasisInventoryConfiguration(
  $subTransactionId: ID,
  $enableFullInventory: Boolean
) {
  setFullCostBasisInventoryConfiguration(
    subTransactionId: $subTransactionId,
    enableFullInventory: $enableFullInventory
  ) {
    success
  }
}
```

`subTransactionId` identifies the sub-transaction, and `enableFullInventory` is the Boolean switch. The call also deletes the affected asset's existing cost basis records and triggers a recalculation automatically.